**Q: I've been an engineer a long time, and I'd expect Claude Tag to just do whatever a senior person spells out in Slack. Isn't that how it goes?**

It went differently in a case at Valence, described in the Claude Tag guide for startups (November 13, 2026). Valence works with the world's largest employers and offers Nadia, an AI coach. An engineer explained in Slack how to make an urgent product change that an important client had requested. Claude Tag identified that additional changes were needed, because the same configuration lived in two spots. Without that catch, the change would have been incomplete.

Sameer Bansal, principal AI engineer at Valence, said: "It didn't just agree with the expert. It caught duplicated configuration, the kind of thing humans lose track of."